# Troubleshooting Claude Desktop on Windows after v5.1231.0

Claude Desktop v5.1231.0, released on 2026-11-10 with Claude Code 2.1.321 bundled, changed four behaviors on Windows that can be mistaken for faults.

**The app shows "Claude could not start", or nothing opens at sign-in.** From this version, Claude could stop at launch when another program kept using a file that Claude needed. The stop came with the message "Claude could not start", except when Windows started Claude at sign-in, where it came with no message. Close other programs or restart the computer, then open Claude again.

**The app's data is in a different folder.** The release moved Claude's data to `%LOCALAPPDATA%\Claude-Data`. New installs started there on Windows 10 21H2 or later and on Windows Server 2022, as on Windows 11. Existing data moved there on Windows 10 21H2 or later. If you run the Microsoft Store version or a third-party deployment, nothing changed.

**Computer use won't press a Windows key combination.** The computer use feature was changed to need the "Use system shortcuts" permission before it presses the Windows key together with Tab, a number key or a symbol key. Check that permission first.

**A file refuses to open from Claude.** File opening was changed to refuse Windows file types that install or apply something at a double click. The refused types were:

- .msix and .appx, with their bundles and encrypted forms
- .msu, .ppkg, .xbap, .gadget and .sct
- themes, styles and troubleshooter packs

A refusal for one of these types is the intended behavior of v5.1231.0.